A cautious attorney at a hardware startup worries that asking his assistant to shorten the review turnaround will silently overwrite something, or drag him through the entire setup again.

The `/product-legal:customize` skill in Anthropic's claude-for-legal repository addresses both worries. For any change, it tells Claude to follow a fixed order: show the current value, ask for the new value, explain what changes downstream, confirm, and only then write it to the config. He would see his present review SLA and the consequences of the new one before anything is saved.

One of the skill's guardrails reads "One change at a time", with the instruction not to re-ask the whole interview. Editing the SLA therefore stays confined to that setting.